Every row in the "reasoning tokens" column was blank for a debate-practice site. The site shows Claude's rebuttal word by word as it arrives, and its logging code grabbed usage numbers early in the stream and then stopped looking.

The timing explains the blanks. When a Claude API response that uses thinking (Claude's reasoning before it answers) is streamed, the `output_tokens_details` object shows up in just one place: the final `message_delta` event. That object holds `thinking_tokens`, the part of the billed `output_tokens` total that was spent on thinking. No earlier event in the stream carries it.

The logger should keep reading until the final `message_delta` event, take `thinking_tokens` from `output_tokens_details` at that point, and write the row afterward. A live meter that updates mid-stream can't draw on this field, since the value hasn't arrived yet.